**Craft: a notes plugin on the Claude Marketplace**

Craft appears among the plugin pages of the Claude Marketplace, at claude.com/marketplace/plugins/craft, under the tagline "Notes & second brain". Its listing describes three activities that a user can carry out directly from Claude: creating structured documents, managing tasks and building a personal knowledge base.

The central idea in the listing is persistence. Craft is presented as giving Claude a persistent workspace, a place where research can be saved, content drafted, to-dos tracked and everything organized into folders. The stated aim, in the listing's words, is that "your best thinking lives beyond the conversation."

Craft's page names 24 tools. Their names point to eight subjects: blocks, Markdown, collections, collection schemas, collection items, tasks, documents and folders. Each name joins a subject to a verb with an underscore, so `documents_create` pairs the subject "documents" with the verb "create".

Five of the 24 tools concern documents and folders, the two subjects tied most closely to the listing's promise of an organized workspace. Four of them are document tools:

- `documents_list`
- `documents_create`
- `documents_move`
- `documents_delete`

Folders have a single tool, `folders_list`. Documents therefore come with the verbs list, create, move and delete, while list is the only verb that the Craft page attaches to folders. The other 19 tools are spread across blocks, Markdown, tasks and the three collection-related subjects.